**Getting Claude to check its work on complex tasks**

Complex agent tasks, such as creating a video, are where it matters most that Claude looks at what it has produced. A developer using the Claude API can steer Claude toward this behavior, known as environment inspection, by writing instructions for it. For instance, the instructions might tell Claude to compare generated content with the original requirements. These instructions go in the system prompt.